To call Claude Managed Agents from a Go program, add Anthropic's SDK to the project and import up to two packages from it. The client and the parameter types come from the package referred to in code as `anthropic`, imported as `github.com/anthropics/anthropic-sdk-go/v2`. Options for configuring the client, an explicit API key for instance, come from `github.com/anthropics/anthropic-sdk-go/v2/option`. Both paths include the `/v2` segment, and one command installs them:

```bash
go get github.com/anthropics/anthropic-sdk-go/v2
```